**`created_by` in a Bedrock memory version**

`created_by` is a field of a memory version, the record of a single change to a memory and who made it, in the beta Claude API on Amazon Bedrock. In the example response of the Retrieve a Memory Version endpoint, `created_by` has `type` set to `"session_actor"` and carries three IDs: `session_id` (`sesn_...`), `session_thread_id` (`sthr_...`), and `tool_use_id` (`sevt_...`).

```json
"created_by": {
  "session_id": "sesn_011CZkZAtmR3yMPDzynEDxu7",
  "session_thread_id": "sthr_011CZkZVWa6oJjw1rgXZpnBt",
  "tool_use_id": "sevt_011CZkZHLu7fYzm1hXNPeRjv",
  "type": "session_actor"
}
```